**Annotations missing from the retry after a refusal**

*I registered a request-annotation middleware first and the Anthropic SDK's refusal-fallback middleware second. The original request runs through my annotator once, but my code isn't called again for the request that goes to the fallback model. Bug?*

That is the expected behavior. When Claude declines a request with `stop_reason: "refusal"`, the refusal-fallback middleware sends it again to a fallback model, and this second request passes only through middleware registered after the refusal-fallback middleware. Your annotator sits before it, so the resend skips your code. Swap the two: register refusal fallback first, then the annotator. The same placement applies to a logger or a timer that needs to observe the fallback request.